A fintech merchant console unfamiliar to the attendees, a real ticket, and a change that gets planned before any code is written make up the working example in Anthropic and Tenex's Virtual Claude Code Workshop. The workshop chose a real codebase over a to-do app and strings these pieces together as a single continuous workday with Claude Code, not as a feature tour.